A Claude Design project whose original at claude.ai/design has become read-only following a move cannot have that move reversed. Both effects come from the same action: the project's owner choosing Move to Claude in the project. Anthropic's December 1, 2026 changelog put the warning in one line: "A move can't be undone, and the original becomes read-only."